Producers using a music-mixing assistant on Claude Mythos 5.2 want summaries of long sessions to list every track's settings. The developer would like to write the summarization prompt, and also hopes the summary will capture why the model chose each setting, which often appears only in its reasoning.

Server-side compaction in the Claude API accepts a custom summarization prompt in its `instructions` parameter. The second wish depends on the kind of compaction. Claude Mythos 5.2 has preserved thinking (its `thinking` blocks are verified against the conversation that produced them), and on such models threshold compaction with custom `instructions` summarizes without the earlier thinking. The summarizer of on-demand compaction always reads it.

On-demand compaction, under the beta `compact-2026-09-04`, therefore suits this assistant. Its models and platforms are named on the Compaction and preserved thinking page, so the developer should confirm availability first.